**Import configuration… on a device without MDM**

**Import configuration…** loads an exported **JSON config** file into Claude Desktop on 3P (third-party inference), which is how a device without MDM (mobile device management) is set up. The administrator exports **JSON config** and sends the file to the user. In the in-app configuration window, the user then:

1. Opens the configuration picker at the top right.
2. Chooses **Import configuration…**.
3. Selects the file.
4. Clicks **Apply Changes**.
5. Clicks **Relaunch now**.

The file holds the API key in plain text, so treat it as you treat the key.